A new hire at a logistics company starts Claude Code, types a short question and gets an error. He assumes he typed something forbidden and rewords the prompt twice, with the same result:

```text
API Error: 400 ... context_management: Extra inputs are not permitted
```

The "extra input" is a field in the request that Claude Code sent, not a phrase in his prompt. `Extra inputs are not permitted` means the endpoint that received the request rejected one of its fields as an input it doesn't accept, and the endpoint's message names that field. Here it is `context_management`.

The field name decides the next step. For `context_management`, he updates Claude Code to v2.1.304 or later, which sends the request once more without the field. For `defer_loading` or `tool_reference`, the version to reach is v2.1.305 or later.